Users of a note-taking app pick their AI model from a dropdown that was typed in by hand long ago. Support tickets say that four choices never work on the Claude API. All four were retired in early 2026 and are no longer available:

- Claude Haiku 3 (`claude-3-haiku-20240307`): Apr 20, 2026
- Claude Sonnet 3.7 (`claude-3-7-sonnet-20250219`): Feb 19, 2026
- Claude Haiku 3.5 (`claude-3-5-haiku-20241022`): Feb 19, 2026
- Claude Opus 3 (`claude-3-opus-20240229`): Jan 5, 2026

The dates apply to the Claude API, Claude Platform on AWS, Claude Models on Google Cloud (Anthropic managed) and Microsoft Foundry; Amazon Bedrock and Google-managed Google Cloud set their own schedules.

The developer removes the four entries and fills the dropdown from the Models API, which returns live model data. In the Python SDK, iterating the result paginates automatically:

```python
choices = [(m.id, m.display_name) for m in client.models.list()]
```